**Q: Some of my MongoDB queries are sluggish and I'm new to tuning. Can the MongoDB Atlas plugin for Claude tell me what to look at?**

It can bring you advice from the Atlas Performance Advisor. Under its "Optimize performance" feature, the plugin's Claude marketplace listing names three things that it gets from the Performance Advisor: index suggestions, schema recommendations and slow query analysis. The slow query analysis speaks most directly to your sluggish queries, while the other two concern your indexes and schema. The plugin's tool list includes `atlas-get-performance-advisor`, whose name refers to that advisor.